What a small business owner really needs from an integration is a correct morning brief, and technical elegance is not part of that requirement. It follows that a CSV file delivered reliably each day is preferable to a live API link that fails every quarter. Anthropic gives Claude this rule of thumb for picking between workable ways to connect a tool in the build-connector skill of its Small Business plugin, in the GitHub repository anthropics/knowledge-work-plugins.